A sixth-grade teacher has picked an article she loves for a close-reading lesson but is unsure whether it is too easy or too hard for her grade. The English Language Arts sequence in Anthropic's `k12-lesson-plan-creation` skill, which runs when the Learning Commons Knowledge Graph tools are available, includes a text complexity check for this case. The check applies only if an anchor text, the main text that the lesson is built around, has been identified, either by the teacher or by the Knowledge Graph. When there is one, the skill tells Claude to note whether the text's Lexile measure falls in the correct grade-band range of the Common Core State Standards (CCSS). If the Lexile falls outside that band, Claude is told to flag it.